**Fewer preference records than members**

Getting fewer records than the organization has members is normal for the Claude Compliance API user preferences endpoint (beta, Claude Enterprise organizations only). Its default list skips people who set neither `conversation_preferences` nor `cowork_global_instructions`, and it also skips people whose instructions the endpoint withholds. A row for each current member, with `null` standing for both unset and withheld values, comes from adding `include_unset=true`. For the opposite need, looking at a handful of known people in either list, send no more than 10 of their user IDs in `user_ids[]`.